**Is there a rule of thumb for when a Claude API call is too long to send as one ordinary non-streaming request?**

Ten minutes is the mark to watch. Long-running Claude API requests, especially those over 10 minutes, should go through the streaming Messages API or the Message Batches API. Output size counts as well: avoid setting a large `max_tokens` value unless you use one of those two APIs.

If the quality of your network is the main worry, look at the Message Batches API first. With batches you poll for results, so the work doesn't depend on one connection staying up without interruption. That lowers the risk that a network problem makes the request fail.